Rewriting the prompt is not the first move when Claude overthinks or underthinks on the Claude API. The frequency and depth of thinking respond mainly to the effort level, which runs from `low` through `medium`, `high` and `xhigh` to `max`, so that gets chosen first. If the amount of thinking remains off at that level, guidance in the prompt comes next. Effort first and wording second is the sequence for steering adaptive thinking.